**Pull request description: finish the exit paths for connector sign-up with Claude**

**Context.** Our authorization server handles sign-up from our Claude connector through signing in with Claude, a beta service. Claude sends us an authorization request, which we save with a timestamp, and we send our own sign-in request to `auth.claude.com`. This change covers the ways that the flow ends without a connection, plus one account fix.

**Exits that report to Claude.** Each uses the `redirect_uri` and `state` from Claude's request.

| Trigger | Redirect carries |
| --- | --- |
| Person declines on our permission screen | `error=access_denied` |
| Our sign-in request returned `access_denied`, and the person then cancels | `error=access_denied` |
| Our sign-in request failed for another reason, and the retry also failed | `error=server_error` |

**Exits that stay away from Claude's `redirect_uri`.** A callback with an unrecognized `state`, or with `iss` missing or wrong, now goes to an error page on our site. A request saved more than 30 minutes before the redirect now gets no redirect, since Claude refuses it; we ask the person to connect again from Claude instead. Reviewers should confirm that the age check also covers a person who lingers on our sign-up steps.

**Account fix.** We treat an already logged-in person as logged out for this flow. When they then sign in as someone else, the choice of account is ours. The code now logs them in to the chosen account and names it on the permission screen. The old code stored the ID token's `sub` on the account that the browser was logged in to beforehand, which must not happen; that write is deleted.